**A Python tool asks for a file, but Claude never sends one**

Priya builds a contract-storage product with a Claude connector from the Connectors Directory. She wants users to save PDFs from a chat into it, but her `FastMCP` tool never receives a file.

Receiving files uses the experimental MCP extension File Uploads and Downloads, which can have breaking changes. `FastMCP` in `fastmcp` 4.0.10 and `MCPServer` in `mcp` 2.3.0 turn an upload request returned as a dictionary into an ordinary result. Priya needs the low-level `Server`, tested with `mcp` 2.3.0:

```python
from mcp.server.lowlevel import Server
from mcp.server.transport_security import TransportSecuritySettings

FILES = "io.modelcontextprotocol/files"

server = Server("example", on_list_tools=list_tools, on_call_tool=call_tool)
server.extensions[FILES] = {"upload": {}}
app = server.streamable_http_app(
    json_response=True,
    transport_security=TransportSecuritySettings(allowed_hosts=["mcp.example.com"]),
    auth=AUTH,
    token_verifier=TOKEN_VERIFIER,
)
```

The `extensions` line advertises uploads. She defines the two handlers, `AUTH` (an SDK `AuthSettings`) and `TOKEN_VERIFIER` (an object with an async `verify_token` method). Both sign-in values have to stay, because without them a call with no token reaches her tool.